A developer at a furniture retailer wants a quick Java demo of an AI agent that writes assembly-guide drafts. His plan is to jump straight to starting a run and worry about defining the agent later. Then he reaches the point where the run asks which agent to use, and he has nothing to give it.

Claude Managed Agents (beta) has a fixed order: a session needs an agent that already exists. Creating the agent is the required first step, and in the Anthropic Java SDK that is `client.beta().agents().create()`. The model, system prompt and tools are set on that agent object.

Once the agent exists, he can call `client.beta().sessions().create`, pointing to it with `.agent(agent.id())`. The first step happens only once, because agents are persistent. He stores the ID in the demo's setup and reuses it for every later session.